Priya, a backend developer at a logistics firm, adapted one of Anthropic's starter projects for her team and found a way to make it better. She also has an idea for a starter project that does not exist yet, and she wonders whether outside suggestions are wanted.

They are. Claude Quickstarts, the GitHub repository `anthropics/claude-quickstarts`, is a collection of projects that help developers start building applications with the Claude API, and its README says: "We welcome contributions to the Claude Quickstarts repository!" The invitation covers two kinds of ideas: new quickstart projects and improvements to existing ones.

The README names two ways to bring an idea forward: open an issue or submit a pull request. Priya could describe her new project idea in an issue on `anthropics/claude-quickstarts` and send her improvement to the existing project as a pull request.